**Will the Rust SDK retry a stream that fails partway?**

*I've shipped plenty of API clients and I was counting on the Claude API Rust SDK to quietly retry if a streamed response dies halfway through. Can I rely on that?*

Don't count on it: the Rust SDK does not retry a stream after it has started. If the failure comes while you are reading events, any second attempt has to come from your own code.

```rust
while let Some(event) = stream.try_next().await? {
    if let Some(text) = event.text_delta() {
        print!("{text}");
    }
}
```

In this loop, where `stream` comes from `client.messages().create_stream(params).accumulate().await?`, the `?` passes errors up to the caller. An API error in the middle of the stream is `anthropic::StreamError::Event`, which has a `kind()` method you can check when deciding what to do.